The cost-asymmetry summary in the QuickDesign skill (anthropics/claude-plugins-community) compares three steps of a paid video pipeline. The Gate 1 plan summary costs 0, and catching a wrong duration or resolution there, before any generation, saves 100%. A banana edit, the Nano Banana reference image, costs 12-48 credits, and catching wrong framing or composition at that point saves 50× downstream. A Seedance reference-to-video (R2V) run costs 400-600 credits; if it is wrong, the credits are already burnt and the re-run brings the cost to 2x the original.